SAMI is the sales side of Cox Communications' "ami" suite of marketing and sales agents and, like the rest of the suite, runs on Claude through Amazon Bedrock. It can help proactively identify high-priority opportunities for a seller and then help pursue them. SAMI automatically assembles prep documents, call scripts and customer emails containing account history, product usage, prior call-center sentiment, propensity to buy, a recommended micro-industry-specific script and competitive intelligence from public signals. The June 29, 2026 Claude case study describes these functions.